**Estimating output tokens for a heavily cited response**

Measuring the raw JSON of a reply overstates output tokens if the reply cites many search results. In the Claude Messages API, each citation of a `search_result` block (your own text, supplied with a `source` and `title`) reproduces the blocks it refers to, and ten citations mean ten such reproductions in the payload. That reproduced text doesn't count toward output tokens. The field to leave out of an estimate is `cited_text`, found on citations whose `type` is `"search_result_location"`.